While writing a small HTTP client for a museum's audio-guide script generator, a developer needs to know which URL to send Claude requests to on Azure, and whether switching login methods later will change it. In Claude in Microsoft Foundry, the endpoint is built from the name of the Foundry resource, the container that holds security and billing configuration:

```
https://{resource}.services.ai.azure.com/anthropic/v1/*
```

The resource name fills the `{resource}` slot. A resource called `example-resource` therefore produces URLs beginning with `https://example-resource.services.ai.azure.com/anthropic/v1/`.

Both supported authentication methods, API keys and Microsoft Entra ID tokens, use this same format. The museum's client can keep its URL logic if it moves from a key to tokens. The deployment name plays a different role: it goes in the request's `model` parameter.